**Q: My classifier starts the assistant turn with `{` and sets `top_k`. Will that run on Claude Haiku 5.5?**

Both parts return a 400. Claude Haiku 5.5 rejects an assistant prefill (starting the assistant's reply yourself) and rejects any `top_k`. It also refuses a non-default `temperature` or `top_p`, and `thinking: {type: "enabled", budget_tokens: N}`. On API version `2026-10-21` the sampling rule is stricter, and any value of `temperature`, `top_p` or `top_k` fails.

Claude Haiku 4.5 behaves differently. It accepts prefill and `budget_tokens` on every API version, but it accepts the sampling parameters only on `2023-06-01`. Your classifier as written therefore runs on Claude Haiku 4.5 with `2023-06-01`. For Claude Haiku 5.5, remove the prefill and `top_k`.